**Model names come from our config file, and people edit it often. Can a startup check confirm that the configured model handles calls left running?**

On the Claude API, it can. Look the model up in the Models API and read this value:

```
capabilities.async_tools.supported
```

It tells you whether the model supports async tools, the Messages API feature where your application answers a slow tool call with a `tool_result` block whose `status` is `"running"` and sends the outcome later. The check is worth making because only select models support the feature. Running it before any Messages API request goes out lets your startup code catch an unsupported model early. This lookup is specified for the Claude API, and other platforms have their own lists of supported models.